When Claude uses server-side tools through the Messages API, a single call may execute many tool iterations and come back before the task is finished. The client's job is small: add the returned content to the conversation as an assistant turn, send the request again, and stop only at `"end_turn"`. The unfinished response identifies itself with the stop reason `pause_turn`. This Python SDK loop assumes `request["messages"]` is the `messages` list.

```python
for turn in range(max_turns):
    with client.beta.messages.stream(**request) as stream:
        response = stream.get_final_message()
    messages.append({
        "role": "assistant",
        "content": [b.model_dump(exclude_none=True) for b in response.content],
    })
    if response.stop_reason == "end_turn":
        break
```